**Worked Example: Repurposing a Long Interview with VideoDB**

An editor has a long interview on YouTube and wants an outline, one exact excerpt, several vertical videos and a subtitled version. The VideoDB plugin for Claude has a command for each. Below, `<YouTube link>` stands for the interview's address; a URL or an `m-` id is accepted in the same position.

The project has no VideoDB connection yet, so the editor begins with `/setup`. That command handles the SDK, the API key and the hosted MCP server, then verifies the connection.

An outline comes next. The `/summarize` command summarizes or analyzes a video, and its options are key points, chapters, action items, "scene by scene" and "editing breakdown". The editor asks for chapters:

```
/videodb:summarize <YouTube link> chapters
```

For the excerpt, `/clip` takes either a range written as mm:ss-mm:ss or a "highlights of ..." phrase for a highlight reel. The editor knows the times and uses a range:

```
/videodb:clip <YouTube link> 01:10-01:40
```

The vertical videos go to `/shorts`, which picks the best moments of a long video for Shorts, Reels or TikToks. After the link, the editor can state how many, how long and what kind of moments:

```
/videodb:shorts <YouTube link> [how many, how long, what kind of moments]
```

Last, `/subtitles` burns subtitles into the video in a chosen style, and "translate to Spanish" is another listed choice:

```
/videodb:subtitles <YouTube link> "white on black box"
```

Had the editor wanted the transcript as text instead, the command to use would be `/videodb:transcript`.